**Example code for keeping thinking across a compaction uses `claude-fable-5-1`, so I take it Claude Fable 5.1 works on every cloud?**

Almost, with one gap: Microsoft Foundry (hosted on Azure) doesn't list it. Compaction and preserved thinking is the Messages API beta in which thinking blocks in turns kept after an API-written summary can stay valid. Claude Fable 5.1 supports it on five platforms: the Claude API, Claude Models on Google Cloud (Google managed), Microsoft Foundry (hosted on Anthropic), Amazon Bedrock and Claude Platform on AWS.

If your deployment is Azure-hosted Foundry, choose among Claude Opus 5.5, Claude Sonnet 5.6, Claude Sonnet 5.5 and Claude Haiku 5.5, the four models listed there. The feature requires the `compact-2026-09-04` beta header.